Elena is upgrading a test suite across two hundred files with Claude Code. She has clicked approve so many times that she no longer reads what she is approving, and she can't step away from the keyboard.

Auto mode is the Claude Code permission mode for long tasks like this. Claude executes without routine permission prompts, and a classifier model reviews actions before they run, blocking any it judges risky. The classifier watches for three things: actions that exceed what was requested, actions aimed at unrecognized infrastructure, and actions that follow hostile content Claude read.

Provided her model and organization meet its requirements, she can start in it directly:

```bash
claude --permission-mode auto
```

Fewer prompts do not amount to guaranteed safety. The test upgrade suits auto mode because Elena trusts its general direction. On sensitive operations, it is no substitute for her own review.